Two requests go out for every question in a wine shop's pairing advisor. The first lets the customer watch the suggestion appear, and the second fetches a complete copy for the order history. The developer assumed live display and a finished result needed separate calls.

One request covers both in the Claude API's Python SDK. The `client.messages.stream()` helper exposes `text_stream`, which yields text chunks as they arrive, and `get_final_message()`, which returns the full message. Loop over the first, then call the second inside the same `with` block:

```python
with client.messages.stream(
    model="claude-opus-5-6",
    max_tokens=64000,
    messages=[{"role": "user", "content": "What goes with mushroom risotto?"}]
) as stream:
    for text in stream.text_stream:
        print(text, end="", flush=True)

    final_message = stream.get_final_message()
```

The helper accumulates state while it streams, so `final_message` is the same reply the customer just read, ready to store.